Adaptive thinking, the Claude feature in which the model determines per request whether to think and for how long, is available on select Claude models. For data handling, it is eligible for zero data retention, with restrictions that apply to Covered Models, and it is eligible for HIPAA readiness. The applicable endpoint for this eligibility is `/v1/messages`.